A request can ask for `speed: "fast"`, complete without any error, and still show `usage.speed` as `"standard"`. That happens with Claude Opus 4.6 when the `fast-mode-2026-02-01` beta header is sent: the model doesn't support fast mode, so the work runs at standard speed. Anyone trying this on Claude Models on Google Cloud (Anthropic managed) sees a `400` error instead, because the header does not make the Claude Opus 4.6 request succeed on that platform.